**Batch API and pre-fetched inputs**

The Batch API is where Claude work belongs when no one is waiting on the response. A task built as a tool loop can still qualify: if necessary, the application fetches the loop's inputs in advance and flattens it into one request. Two cases rule this out. One is a user waiting for the answer, and the other is a task where flattening changes how the model reasons.